A developer named Tobias maintains back-office software for small firms, and his team keeps its pay data with a US payroll provider. Before he recommends connecting Claude to that provider, he wants to know which kinds of records Claude could reach: only pay runs, or also people, taxes and money movements.

His provider is Check, a US payroll infrastructure platform, and the Check listing in the Claude marketplace spells out the scope. The server links Claude to the Check Payroll API, and through it eight kinds of things can be managed: companies, employees, contractors, payrolls, tax parameters, filings, payments and embedded UI components. Tobias can therefore tell his team that the connection covers contractors as well as employees, and filings and payments as well as payrolls.